All tools from one MCP server share a resolved default configuration, and the public-beta Anthropic Terraform provider makes it readable for a Managed Agents agent on Amazon Bedrock. It consists of a permission policy for tool execution, `permission_policy`, and a Boolean named `enabled`. Both values are read-only. Within the `anthropic_beta_bedrock_agent` data source, this server-wide default is the `default_config` attribute of the `tools.mcp_toolset` nested schema.

```text
tools.mcp_toolset.default_config.enabled
tools.mcp_toolset.default_config.permission_policy
```